`sts:AssumeRole` and `sts:SetSourceIdentity` are the two calls that a narrower AWS organization policy exception has to allow for customer-owned storage on Amazon S3 under Enterprise Frontier Safeguards (EFS), a beta feature. Both come from IAM roles in Anthropic's AWS account. Those roles have names beginning with `anthropic-storage-broker-` or `anthropic-review-broker-`.